`autoMode.classifyAllShell` is a Claude Code setting that, when `true`, suspends your Bash and PowerShell allow rules. It applies while auto mode is active and in plan mode while the classifier, which judges whether tool calls are safe to run, reviews commands. The tradeoff is speed: in both modes, a command that only an allow rule would have approved takes longer, because it waits for a classifier decision.

```json
{
  "autoMode": {
    "classifyAllShell": true
  }
}
```